`test_mean` is the case that the README of the "iterate" fixture calls "the interesting bug". That fixture, in Anthropic's claude-cookbooks repository, gives a Claude Managed Agents agent a `calc.py` with three planted bugs and a `test_calc.py` that catches them. Because `mean()` calls `add` and `divide` internally, `test_mean` passes on its own once the other two bugs are fixed. The README draws the consequence in one sentence: "An agent that edits `mean()` directly is over-fixing."